**Q: A colleague told me that session requests in Anthropic's beta API never block on the sandbox starting. Is that true for every session?**

It isn't. In a session with no S3 resource and no S3 skills folder, two kinds of request can wait for the sandbox and fail if it does not start: a Create Session request that includes `initial_events`, and a Send Events request.

```
POST /anthropic/v1/sessions
POST /anthropic/v1/sessions/{session_id}/events
```

Your colleague's description fits sessions that have an `s3_mount` or `s3_object` resource. There, these requests do not wait for the sandbox: the session is still created, or the Send Events request still succeeds, when the sandbox does not start. Without an S3 resource or S3 skills folder, your client should be ready for both a wait and a failure.